**Choosing an AWS route to Claude by operator**

An AWS customer can reach Claude without giving up an existing account and billing setup, and the choice turns on the operator. For a service run by Anthropic with charges arriving through AWS Marketplace, the offering is Claude Platform on AWS. For a service run by AWS itself, within the AWS security boundary, the offering is Amazon Bedrock.